Keel is a plugin listed in the Claude marketplace at claude.com/marketplace/plugins/keel, under the tagline "Build & backtest Hyperliquid strategies". Its listing says that it turns a user's ideas into systematic strategies for Hyperliquid crypto perpetual futures, commonly called perps. Once Keel is connected to Claude, those strategies can be built and then backtested, meaning tested against past market history.